**Surely `created_at` is at least safe for catching brand-new Safety Cases?** *I'll handle closures separately.*

It isn't safe even for that. In Claude Platform's Safety Cases API (beta), a filter on `created_at` can miss a new Safety Case. It also misses any case that closes or gets a Safety Notice (a message from Anthropic) after you first read it.

Filter with `updated_at[gte]` instead. A request with that parameter returns the Safety Cases that opened, closed, or got a Safety Notice since the time you pass. One query therefore covers both new arrivals and closures, and the separate closure job you were planning isn't needed.